**Am I right that a /review-contract report says up front whether it was checked against our own positions or just general norms?**

Yes. In Anthropic's Legal Productivity Plugin, the /review-contract output opens with a Contract Review Summary, and its last field, Review Basis, reads either Playbook or Generic Standards. The playbook is your organization's set of standard positions, acceptable ranges and escalation triggers. A generic review uses widely accepted commercial standards as the baseline instead. The template looks like this:

```
## Contract Review Summary

**Document**: [contract name/identifier]
**Parties**: [party names and roles]
**Your Side**: [vendor/customer/etc.]
**Deadline**: [if provided]
**Review Basis**: [Playbook / Generic Standards]
```

The other four fields name the document, list the parties with their roles, record which side you are on, and give the deadline if you supplied one.